**I'm guessing that when two documents disagree, the knowledge-wiki quickstart's wiki picks the better number and throws out the other one. Is that how it works?**

No. The wiki built by the knowledge-wiki quickstart in anthropics/claude-quickstarts is meant for agentic retrieval that keeps its sources and its conflicts. Every fact carries its provenance, a conflict between documents is kept as a conflict, and a figure that has been superseded stays superseded. The README's reason for building a wiki in the first place is that agents searching documents start from scratch on every question, and the facts that lie between documents aren't found in any single passage.